**Can other people see my conversations with Claude?**

*I just started using Claude. Are my chats visible to anyone else on the internet, or do I have to lock them somehow?*

You don't need to lock anything. Every chat you have with Claude starts out private, and that is always the default. If you want someone else to read a conversation, you share it, which produces a snapshot of that conversation that you can pass along as a direct link. On Team and Enterprise plans there is no public sharing. Users there share within their organization by default, and an admin can also permit inviting specific outside people.